**Q: Where are the in-meeting chat interfaces declared in the Zoom Windows Meeting SDK, and what are they called?**

The Zoom plugin's architecture guide places them in `meeting_chat_interface.h`. The listener interface is `IMeetingChatCtrlEvent`, whose callback `onChatMsgNotification` receives an `IChatMsgInfo*`. The controller interface is `IMeetingChatController`. Its `SetEvent` method registers the listener, and its `SendChatTo` method takes a receiver and the message content, both as `const wchar_t*` wide strings. Each interface has more methods than the ones the guide shows.

```cpp
class IMeetingChatCtrlEvent {
    virtual void onChatMsgNotification(IChatMsgInfo* chatMsg) = 0;
    // ... more methods
};

class IMeetingChatController {
    virtual SDKError SetEvent(IMeetingChatCtrlEvent* pEvent) = 0;
    virtual SDKError SendChatTo(const wchar_t* receiver, const wchar_t* content) = 0;
    // ... more methods
};
```